**The `tools` array holds server tools, client tools and the advisor**

The `tools` array of a Claude Messages API request is the single place to declare server-side tools such as web search (`web_search_20250305`), the beta advisor tool (`advisor_20260301`) and your own client-side custom tools. With all three kinds listed, the executor model that handles the task can search the web, consult the higher-intelligence advisor model and call your tools within one turn. The plan returned by the advisor can inform which tool the executor reaches for next.